**File-writing tool calls carry huge arguments. Can Claude API context editing drop those too?**

Yes, with `clear_tool_inputs`. Context editing is a beta feature (header `context-management-2025-06-27`), and its tool result clearing strategy, `clear_tool_uses_20250919`, uses this option to decide whether a tool call's parameters are cleared along with its result. The default is `false`, which clears only the results and leaves Claude's original tool calls visible. Turn it on in Python like this:

```python
{
    "type": "clear_tool_uses_20250919",
    "clear_tool_inputs": True,
}
```

With that setting, the call parameters are cleared together with the results. The option doesn't touch a tool call that you answered with `status: "running"`, and it doesn't clear that call's results.